Two editors on a product marketing team give their drafting agent opposite corrections in the same week. The team's director asks which one should shape its future work, and whether every comment deserves to.

That kind of choice is a topic of the on-demand webinar "How Warp builds self improving agents on Claude" on claude.com. It presents Warp's approach to evaluating feedback signals and deciding what an agent should learn versus ignore. The question arises because Warp's agents, as the webinar page describes them, study a team's corrections and rewrite their own skills. The page lists this material under the heading "Frameworks you can steal", offering it for other teams to reuse. The director can watch Warp founder and CEO Zach Lloyd and Anthropic's Applied AI team, then apply the frameworks to her own agent.